The Zoom plugin's Raw Data Pattern page for the Electron Meeting SDK lists three typical use cases for raw data flows, meaning flows in which an app receives frames or samples from meeting streams. The first is local AI processing, the second is quality monitoring, and the third is compliance capture. The page belongs to the partner-built Zoom plugin for Claude in the anthropics/knowledge-work-plugins GitHub repository, and it presents these three as typical uses of a technique that it calls advanced.